Two venues are suggested to people who post their own projects as issues on the Claude Cookbooks repository: r/ClaudeAI on Reddit and the #share-your-project channel on Anthropic's Discord. The reasoning is that the repository handles cookbook issues and does not serve as a community showcase. Such posts are classified as Community Resource and receive thanks, a redirect and then closure. The policy and its sample reply appear in the review-issue command (`.claude/commands/review-issue.md`) of anthropics/claude-cookbooks.